A finance engineer at a legal-research platform pulls per-customer Claude costs and finds zeros for her busiest client, who sent requests all month. She suspects a broken export.

The zeros are expected. Her platform uses linked billing (beta), where each request is paid either by the platform or by the customer's own linked Claude Console organization. The cost endpoint of the Usage and Cost Analytics API (beta) has two fields with different meanings:

- `amount` is the platform's own cost before credits. It is 0 for requests that the customer pays for.
- `list_amount` is the cost at list price, whoever pays.

With results grouped by `user_profile_id`, she uses `amount` to see what her platform spent and `list_amount` to gauge the client's activity at list price. Neither field reveals what the customer actually pays Anthropic.